**Why Claude Desktop shows the claude.ai sign-in on an agency device**

An agency user may open Claude Desktop and see the ordinary claude.ai sign-in. The user hasn't installed the wrong app, since Claude for Government has no government-specific build and relies on the standard Claude Desktop. The app shows that sign-in until the device has the configuration that ties it to Claude for Government, namely the managed settings that the agency's IT team deploys.